Tool calls in the Claude API have a latency floor: every call is at least one extra round trip. With a client tool, for example, the model asks, the application executes and reports back, and only then does the model continue. Substantial tasks may justify that cost, but for a lightweight task the overhead can exceed the work itself, which is one reason to skip tool use there.